A Ruby developer runs a podcast-hosting app whose assistant transcribes episodes through a background job. A long episode takes minutes, and the host would like Claude to draft a title in the meantime. Async tools on the Claude Messages API suit custom tools this slow. The app acknowledges the transcription call immediately and delivers the transcript later in a second `tool_result` for that call.

In the Ruby SDK, the wait tool is a plain hash in `tools`:

```ruby
client = Anthropic::Client.new(max_retries: 10)
wait_tool = {type: "wait_20261101", name: "wait", max_wait_seconds: 600}
```

The acknowledging `tool_result` carries `status: "running"`. Claude calls `wait` when nothing remains to do or say before the transcript arrives, and the app answers that call, applying the 600-second limit itself. With `max_retries: 10`, a brief API overload is less likely to end the loop while a transcription is still going.